Work meant for an audience, such as a mockup, a deck, or a shared document, can be requested from Claude on a paid plan. Once it exists, the user changes it by hand or describes the changes to Claude, and afterward exports it or sends a link. Each kind of output has its own tool: on-brand visuals and mockups come from Claude Design, presentations from Claude Slides, and living documents written with Claude and a team from Claude Docs.